Path-scoped rules, the Claude Code rules that load only when Claude reads files matching their `paths:` frontmatter, are Anthropic's recommended home for file-specific constraints such as "migrations are append-only." Anthropic also advises choosing one over a nested CLAUDE.md file when the instruction concerns a cross-cutting concern, or a file that appears in multiple (but not all) corners of the codebase.